`cma-dispatcher`, which hands Claude Managed Agents sessions to Kubernetes sandbox pods, treats credentials in `ANTHROPIC_BASE_URL` differently for itself and for sandboxes. A user name and password written ahead of the host are left out of the dispatcher's own requests, so an error that quotes a request's URL does not contain them. Sandboxes, however, are handed the URL whole, with the user name and password included.